**Q: Which annotation values do the two tools in the TypeScript MCP weather server use, and where do I put them?**

Both `get_alerts` and `get_forecast` only read data, and they read it from an outside service, the National Weather Service API. The Model Context Protocol (MCP) weather server tutorial (TypeScript MCP SDK 2.0.0 or higher) therefore defines one shared object of annotations, which are hints to the host about a tool's behavior:

```typescript
const weatherToolAnnotations = {
  readOnlyHint: true,
  destructiveHint: false,
  idempotentHint: true,
  openWorldHint: true,
};
```

Each tool passes this object in the `annotations` field of its config in `server.registerTool()`, written as `annotations: weatherToolAnnotations`. The values guarantee nothing, and a host such as Claude for Desktop should rely on them only for servers it trusts.